Claude Code is the tool that health insurer Curative uses to improve its agent system from outside the individual runs. Every few days, CEO Fred Turner gives it the same prompt: sample the last 10,000 runs, flag anything weird, and open a PR (pull request) to fix it. In Turner's words, "The improvement loops come from running Claude Code over lots of historic conversations and asking how could this have gotten better." Curative's agents include Gwen, which negotiates provider contracts and keeps no memory across deals.